Passwords, keys, patient data, and unpublished results should stay out of any feedback email about Claude Science. Messages are summarized by Claude, shared within Anthropic, and may be used by Anthropic to improve its products and safety models. With those items left out, a user who needs more compute, for example, can describe the need in an email to claude-science-feedback@anthropic.com.